**AWS Amplify plugin: Gen 2 guided workflows**

The AWS Amplify plugin's listing on the Claude marketplace describes its Gen 2 use in one sentence: "Build full-stack apps with AWS Amplify Gen 2 using guided workflows for authentication, data models, storage, GraphQL APIs, and Lambda functions." That makes five areas with guided workflows, and the listing ties them to Amplify Gen 2 specifically.